An account director is preparing for a client meeting and needs one briefing for his own team and a separate agenda to send outside. He asks what an automated prep process would produce and where the results would land.

Notion's Meeting Intelligence skill, used with a Notion MCP (Model Context Protocol) connection that gives Claude access to the workspace, produces both. Anthropic's December 2025 article on skills and MCP servers lists five steps:

1. The skill identifies relevant pages to search, including projects, previous meetings and stakeholder info.
2. The MCP connection searches and retrieves content from Notion.
3. The skill structures two documents: an internal pre-read and an external agenda.
4. The MCP connection saves both documents to Notion, organized and linked.
5. The skill ensures the outputs match formatting standards.